Collectors use a vinyl-record price guide in which Claude searches the web for sale listings. The developer has heard that Claude can weed out irrelevant results with code, and he assumes that he must declare a sandbox in every request to switch this on. He doesn't need to. The capability is dynamic filtering in the Claude API's web search and web fetch tools: Claude filters search or fetch results inside the code execution environment, before they reach the context window. Code execution powers it, but whenever dynamic filtering runs, the API automatically provisions the code execution that the request needs. The price guide's request therefore needs no code execution tool entry for the sake of filtering, so he can leave that entry out.